**What happens if the memory store can't be mounted when my worker claims a job?**

*Does the agent carry on without memory, or does the session throw an error I can catch? Claude Managed Agents, `self_hosted` environment.*

Neither. Your worker claims work items from Anthropic's queue and mounts the session's memory stores at claim time. If a store can't be mounted at that moment, the worker fails the work item. You get no error event from the session. What you see instead is a session in the `idle` state whose stop reason is `requires_action`. Code that waits for an error event won't detect this case, so check for that state and read the worker's logs, where the mount failure is written.